The benchmark runs for `pr-review-crew`, the pull request review crew of Claude agents in claude-quickstarts, used the dontAsk permission mode. The authors also made one run of the default setup in auto mode, and it matched those results. Auto mode checks commands, and the cost of that check depends on where it happens. Where Claude Code runs its own classifier, the classifier added about $0.74 a pull request; where the server does the check, it is free.